Investors, companies, contacts, deals, notes and fundraisings are six record types in the Carta CRM that can be handled in conversation with Claude. A user can search for them, add new ones, update existing ones and enrich them. The tool that offers these four operations across all six types is the Claude marketplace plugin named Carta CRM.